**My assistant saves notes between sessions. Simplest plan: paste them into the first user message. Any objection?**

One: stored memory belongs only in a `tool_result`. When you move content out of the system prompt to keep preserved thinking valid (the Claude API check, on models like Claude Fable 5.2, that ties thinking blocks to everything sent before them), placement depends on trust. Ask whether your user expects Claude to follow the text. A file they do expect Claude to follow can go in a user message. Text they wouldn't expect Claude to trust, including stored memory and files that other people can edit, goes in a `tool_result` and nowhere else.